**The three values in Anthropic's eligibility columns**

Anthropic's feature eligibility tables rate Claude API features against three data handling arrangements: legacy zero data retention (Legacy ZDR), Enterprise Frontier Safeguards zero data retention (EFS ZDR, in beta) and HIPAA readiness. Features appear in the same groups that the Features overview uses. Every eligibility column holds one of three values: "Yes", "Yes (qualified)" or "No". Data residency, set with `inference_geo` on `/v1/messages`, is rated "Yes" for ZDR and "Yes" for HIPAA, for example.